Before end customers without Enterprise Frontier Safeguards (EFS) can be served Claude Opus 5.6 or a Claude Fable model on Amazon Bedrock, the company providing that access has one account setting to apply, and it applies it Region by Region. For `us-east-1`, the AWS CLI call is shown below; every other Region in use gets its own run with that Region's name after `--region`.

```bash
aws bedrock put-account-data-retention --mode aws_review --region us-east-1
```

The setting it changes is the account's retention mode, set here to `aws_review`.